Omar has a chicken-and-egg worry. He is supposed to connect his agency's login system to Claude for Government, but he cannot see how to get into the web portal before that login system is hooked up.

Tenant administrators, the people who manage an agency's deployment, have a separate way in for this stage. Until single sign-on is connected, Omar enters his email, selects **Email me a sign-in link**, and then opens the link that arrives in his inbox.

The emailed link does not go away once single sign-on is live. Administrators retain it as a fallback. One condition applies: the link works for addresses at a verified domain, so Omar should use an address at the agency domain that has been verified.